A webinar tool for a trade association needs an attendee list, plus buttons that appear only for the person running the session. The developer finds both in the participant methods of `VideoClient` in the Zoom Video SDK for Web, as listed by the Zoom plugin for Claude, a partner-built plugin in Anthropic's knowledge-work-plugins repository. `getAllUser()` returns a `Participant[]`, and `getCurrentUserInfo()` returns the current user. `getUser(userId)` and `getSessionHost()` may return `undefined`, so their results need checking. `getSessionInfo()` returns session info. Three boolean checks describe the current user's role: `isHost()`, `isManager()` and `isOriginalHost()`.

```typescript
const everyone = client.getAllUser();
const host = client.getSessionHost();
if (host) console.log(host.displayName);
const showControls = client.isHost() || client.isManager();
```